Amazon Bedrock handles Claude Managed Agents billing differently from Anthropic's own price list. On Bedrock, AWS bills the usage, and the Claude Managed Agents rates that Anthropic lists, such as $0.08 USD per session-hour of runtime, don't apply. Bedrock is distinct from Claude Platform on AWS, where session token and runtime charges convert to Claude Consumption Units at the standard rate.